**The `--fix` flag of `/code-review`**

`--fix` is a flag for Claude Code's `/code-review` command, which looks for correctness bugs in your changes. With the flag, the review's instructions also ask Claude to apply the findings to your working tree after the review. Without it, the instructions ask for a report only. In both cases any edit passes through your permission mode, and you may be asked to approve the edits.

```text
/code-review --fix
```